**Q: A colleague told me that the Aqua plugin is just a single command called "aqua" with nothing else in the box. Is that accurate?**

No, the plugin lists more than that. Aqua's page in the Claude plugin marketplace names six components under "What's included":

- `aqua`
- `aqua-adapt`
- `aqua-agents`
- `aqua-deploy`
- `aqua-discover`
- `aqua-feature`

The listing also includes a `PreToolUse` hook, which runs before a tool call. The component named `aqua` is the entry point and router for the staged project workflow, while each of the other five handles a stage of AQUA (AI-powered Quality & Unified Application Engineering). For example, `aqua-deploy` is stage 2 and `aqua-feature` is stage 6.